An organization managing how Claude Desktop updates itself can block automatic updates or set an enforcement window for them. Both controls were part of the baseline MDM key set, listed under Claude Desktop v1.3036.0 on 2026-04-16. Blocking auto-updates is a true-or-false setting named `disableAutoUpdates`, and the enforcement window is a whole number stored in `autoUpdaterEnforcementHours`.